A research lead is synthesizing findings from a stack of survey files. Pulling the numbers out is mechanical, while deciding what they support takes careful judgment, and she dislikes paying for the strongest model on the easy half.

Claude Code's dynamic workflows, available from CLI v2.1.154, let her split the work by model. A dynamic workflow is a run in which Claude writes a JavaScript script that spawns subagents in parallel or in stages. By default every agent runs on the session's model. The script can, however, route a stage to a different one, such as a cheaper model for mechanical extraction and the strongest one for the hard judgment calls.

She steers the routing from her prompt, by saying which stage should use which kind of model. The `CLAUDE_CODE_SUBAGENT_MODEL` environment variable works differently: it overrides the model of every agent at once.